After working through an analysis with Claude, a user who wants a deck doesn't have to supply the material again. Claude draws on files already shared, the conversation up to that point, project knowledge and connected tools, so the deck starts from that thinking. Describing the result in the chat is enough to create an artifact, Claude's name for such an output. Where a paid plan (and, on Team and Enterprise, the admin) has the design, deck and doc experiences enabled, the format can be chosen in the composer's Output menu or from the Artifacts tab.